The `counts` layer is where the scvi-tools skill in Anthropic's bio-research plugin keeps raw data, because scvi-tools models require integer count data. The skill copies `adata.X` into that layer before normalization, then names the layer when calling `setup_anndata` on the AnnData object `adata`:

```python
adata.layers["counts"] = adata.X.copy()  # Before normalization
scvi.model.SCVI.setup_anndata(adata, layer="counts")
```